`tags.claude_apps[cost_code]` and `tags.claude_project[cost_code]` are two ways to group by a tag in the Claude Enterprise Analytics API cost report (beta). The first counts the tag across projects, chats, and sessions. The second counts projects only.

```
group_by[]=tags.claude_apps[cost_code]
group_by[]=tags.claude_project[cost_code]
```

Tag filter text travels in the request URL, so it may appear in request logs.